**Approve, Deny, Pend: What Each Outcome Requires**

In Anthropic's anthropics/healthcare GitHub repository, the Prior Authorization Review skill helps health insurance payers review providers' prior authorization requests. Its Decision & Notification subskill (Subskill 2) handles three possible outcomes and gives Claude different instructions for each. A pend is a request held open while the payer asks for more documentation.

| Outcome | What Claude is told to provide | Mistake to avoid |
|---|---|---|
| Approval | A unique authorization number in the proper format for claims processing, plus validity dates | Using a fake or improper number format, or approving without a number and validity dates |
| Denial | Specific reasons citing the exact criteria not met, with policy references, plus appeal rights | Writing a vague reason such as "not medically necessary", or forgetting appeal rights |
| Pend | An actionable request naming the exact documents, dates and details needed | Leaving the documentation request unspecific |

An approval centers on an identifier. The decision record shows the number's shape as `PA-YYYYMMDD-XXXXX`, alongside `valid_from` and `valid_through` dates.

A denial carries two separate duties. One is explanation, tied to named criteria and the policy they come from. The other is notice of appeal rights, which the skill describes as legally required and tells Claude always to include.

A pend is judged by whether it can be acted on, so the request has to spell out which documents, which dates and which details are wanted.

In default mode the skill's AI recommendation is APPROVE or PEND only and never DENY. All recommendations are drafts, and the payer organization remains fully responsible for final authorization decisions.